A verdict like "I've read all 40. Here are the 5 strongest" cannot be checked by anyone, because it names no measure of strength. Without a scoring rubric, rankings rest on impressions and the bias they carry, and the owner has no answer when someone asks why a candidate placed where they did. To prevent this, Anthropic's hiring-screener skill, in the small-business plugin, directs Claude to flag a missing rubric before opening any resume and propose writing one. Its sample wording is "Ten minutes to build one and every score afterward is defensible."